**Making a prompt's name visible in HTTP headers**

A client retrieving a prompt called `code_review` from a Model Context Protocol (MCP) server over Streamable HTTP puts that name in `params.name` of the JSON-RPC body. SEP-2243, dated 2026-02-04, also has the client mirror it into the POST headers. The prompt name goes in `Mcp-Name`, next to the `prompts/get` method in `Mcp-Method`:

```http
Mcp-Method: prompts/get
Mcp-Name: code_review
```